**`authToken()` takes an access token**

`authToken()` is the Anthropic Java SDK builder method for passing an access token yourself. A token issued by Workload Identity Federation is one example of a suitable value. Its counterpart, `apiKey()`, accepts a Developer API key instead. Both methods exist for cases where your code supplies the Claude API credential directly rather than letting the client discover one.

```java
AnthropicClient client = AnthropicOkHttpClient.builder()
    .authToken("my-access-token")
    .build();
```